List RBAC Group Claude Code Managed Settings is an operation in the beta Claude Code Managed Settings API on the Claude platform. It returns the organization's RBAC Groups that have Claude Code managed settings, and it sorts them by precedence, with the highest-precedence group at the start of the list.

```
GET /v1/organizations/claude_code/managed_settings/rbac_groups
```